The page for Anthropic's webinar "Claude Code for Healthcare: How Physicians Build with AI" makes a claim about Claude Code beyond programming. In Anthropic's words, "The capabilities that make Claude Code effective for software development also map well to clinical and scientific workflows." The webinar illustrates this with physicians who build clinical applications using the tool.